# One tool, two callers: how the call path shapes Claude's web search

In the Claude Messages API, a web search can originate in two places. Claude may call the tool directly, or it may call it from code execution, writing a program that filters results before they enter the context window. The second path is dynamic filtering, available with Claude 4.6 and later models and Claude Mythos Preview. The tool's `allowed_callers` field selects the path. All versions accept the field, and from `web_search_20260209` onward its default is `["code_execution_20260120"]` in place of `["direct"]`.

The path first determines how an exhausted search cap appears. `max_uses` limits the searches in a turn. A direct call beyond the limit yields a `web_search_tool_result` error coded `max_uses_exceeded`. An excess call from code execution ends that code execution run with an error.

Counting across requests differs as well. A turn continues into a new request when the request resumes after `pause_turn`, or when its last message consists solely of `tool_result` blocks. Direct searches from earlier requests in the turn count toward `max_uses`; earlier searches that Claude ran from code execution through dynamic filtering do not.

The third difference concerns the response body. `web_search_20260318` and later accept `response_inclusion`, whose default is `"full"`:

```json
{"type": "web_search_20260318", "name": "web_search", "response_inclusion": "excluded"}
```

With `"excluded"`, nested `server_tool_use` and result block pairs disappear from the response if a completed code execution call in that response consumed them, which serves agentic workflows that ignore raw search content. Direct-call results are never dropped, and neither are results from code execution calls that paused before completing, because the next request has to send them back. Token usage is the same under either value, since what Claude reads is the code's output.